A pending invitation on a Claude Team or Enterprise plan is an invite that has been sent but not yet accepted. It takes up one of the organization's available seats immediately, so the seat counts as occupied even though the new member has not accepted. The email invitation lasts 21 days. If the person does not accept within that period, it expires and they need to be invited again.